**My understanding is that Claude in Chrome has one check on what Claude does and a different one on what it reads from web pages. Is that accurate?**

Yes, Anthropic describes two distinct safety mechanisms in Claude in Chrome. The first is a safety classifier, which validates each browser action before that action is performed. The second is a set of separate probes that screen web content for prompt injection, meaning text in a page that tries to pass instructions to the model. The two look at different things: the classifier examines the action Claude is about to take, while the probes examine the content coming from the web.